The build daemon in step 6 of Anthropic's Claude Code migration process, the step that matches behavior between old and new code, is the only process allowed to rebuild the binary. Fixer agents, which work on failed tests, write patches. The daemon batches those patches, rebuilds once, re-runs the affected tests and feeds the results back. This design serializes the most expensive operation instead of letting multiple agents trigger it independently.